From memory, an engineer at a bike-rental company typed a list of Claude models and settings to speed-test for a booking assistant, giving every model identical options. A measured latency search on the Claude API builds that grid from current documentation instead: the Models Overview, Effort Parameter and Thinking pages. The grid takes every current-generation model that the account can call, crosses it with every effort level that particular model accepts, and crosses that with the thinking settings it accepts: on, off, or up-front thinking off. Each resulting cell is one configuration to run on the project's eval, its scored test tasks. Older models are added only if the project runs one now or the user asks. Every other latency lever stays at its baseline setting, meaning today's setup, throughout this sweep.